**Opening fields of the Claude for Legal Company Profile**

The Company Profile template in Anthropic's `claude-for-legal` repository begins with five fields that identify the organization using the Claude for Legal plugins:

- **Practice setting**, the kind of legal practice.
- **Name**, the company or firm name.
- **Industry**, meaning what the company does or the firm's primary practice areas.
- **What we sell / deliver**, covering products, services and who receives them. The answer can be "N/A, law firm".
- **Size**, given as employee count, lawyers or relevant headcount.